Some time ago, systems administrator Ruth blocked `sentry.io` at the firewall as a quick way to stop crash reports from leaving devices that run Claude Desktop on third-party (3P). After a round of updates, she wonders whether the trick still does anything.

It doesn't on current versions. Claude Desktop 18.19841.0 and later send the app's crash and error reports to `claude.ai`, so blocking the Sentry hosts has no effect on reports from these versions. The way to stop the reports is the setting: Ruth sets `disableEssentialTelemetry` to `true`.

Versions earlier than 18.19841.0 send their reports to Sentry, at `sentry.io`, `*.sentry.io`, and `*.ingest.us.sentry.io`. An organization that leaves essential telemetry on should keep those three hosts allowed on its perimeter firewall until every device has updated.